**TypeScript example for a backup model on refusal**

*Need a minimal call: Claude Fable 5.2, with Opus taking over if it refuses. TypeScript SDK.*

Use server-side refusal fallbacks, where the Claude API re-runs a declined request on another model within the same call. The feature is in beta, so the call goes through `client.beta.messages.create` and lists the beta in `betas`. The `fallbacks` array names the backup model:

```typescript
import Anthropic from "@anthropic-ai/sdk";

const client = new Anthropic();
const response = await client.beta.messages.create({
  model: "claude-fable-5-2",
  max_tokens: 16000,
  betas: ["server-side-fallback-2026-07-01"],
  fallbacks: [{ model: "claude-opus-4-8" }],
  messages: [{ role: "user", content: "..." }],
});
```

If `claude-fable-5-2` makes a policy decline, `claude-opus-4-8` gets the same request. This won't work in the Batches API or on Amazon Bedrock, Vertex AI or Microsoft Foundry, and the parameter isn't listed for Claude Platform on AWS.